With the IAM permission `environments.get`, a caller on Claude Models on Google Cloud (Anthropic managed) can use four read routes:

- `GET /v1/environments/{environment_id}`
- `GET /v1/environments/{environment_id}/work` (the work queue)
- `GET /v1/environments/{environment_id}/work/stats` (queue statistics)
- `GET /v1/environments/{environment_id}/work/{work_id}` (one work item)

The predefined role `roles/claude.viewer` holds it, as do `roles/claude.user` and `roles/claude.admin`. It does not extend to `GET /v1/environments/{environment_id}/work/poll`, which is also a GET request but requires `environments.processWork`.